# Troubleshooting: a Claude Code mod draws in the terminal but not in the Desktop app or VS Code

**Symptom.** A Claude Code mod, which is plugin code whose hooks respond to events, shows its drawing when `claude` runs in a terminal. In the Desktop app or the VS Code extension, the same drawing is absent.

**What it means.** There are two broad explanations. The app may not draw the render site (the place in the interface that a `ui.render` hook fills) or one of the elements in the returned tree. Alternatively, this may be a session in which the VS Code extension draws nothing for mods at all. In both cases the rest of the mod's hooks keep running.

**Check 1: app support.** Look up the site in the render sites table and each element in the elements table. Where the app lacks an element, have the hook read `e.surface` and return a tree built from what that app can draw.

**Check 2: extension below 2.1.299.** The VS Code chat panel draws for mods starting with extension version 2.1.299. VS Code's Extensions view shows the installed version, and the update is done from the same view.

**Check 3: extension below 2.1.304 without feature flags.** An extension older than 2.1.304 draws nothing for mods if the session doesn't fetch feature flags. The fetch is skipped by sessions on Amazon Bedrock, Google Cloud's Agent Platform and Microsoft Foundry, and by some others, such as a Claude apps gateway session. Two remedies work: update the extension, or open VS Code's integrated terminal and run `claude` there.